The skill in the Modern Web Guidance plugin, which is listed in the Claude marketplace, locates relevant web development guides for a coding agent by means of a search model. That model has two stated properties: it works offline and it is CPU-efficient. No API keys are required to use the skill.